Rafael sells a chess coaching bot built on Claude and is proud of the instructions behind it. Worried that rival coaches might coax it into reciting them, he has piled on paragraph after paragraph of secrecy rules. He now wonders whether to add even more.

What he fears is called a prompt leak, where the contents of a prompt get revealed. According to the evaluation data in the Claude Cookbook guide "Retrieval augmented generation" (July 2, 2024), leak-proofing a Claude prompt is a trade-off between two factors. One is the risk of a leak. The other is the degradation in model performance that the added complexity can cause.

Before writing another rule, Rafael should weigh how likely and how costly a leak of his coaching instructions really is against the chance that a more complicated prompt makes the coaching worse.